**Q: I'm the IdP admin and was asked to "register the Claude apps gateway". What do I create, and which callback URL does it use?**

Agree on the gateway's hostname first, because the redirect URI must match it. Then create a new OpenID Connect (OIDC) web application in your identity provider and set its redirect URI to this pattern:

```text
https://claude-gateway.<your-domain>/oauth/callback
```

The host must be the same one that the gateway operator sets as `listen.public_url` in `gateway.yaml`, the gateway's configuration file.

Note the `client_id` and `client_secret` that the IdP issues. Both go into the `oidc` block of that file, which lets the Claude apps gateway sign developers in to Claude Code with corporate SSO.